**Questions and answers about Zingage**

These answers draw on Anthropic's customer case study of Zingage, a Claude-powered AI agent platform for home care agencies.

**Which Claude model suited Zingage's work best?**
The company evaluated Claude Sonnet 4.5 and Claude Opus 4.5. It found that Sonnet gave the best balance of cost, quality, and latency for the majority of its workflows.

**What languages does it handle on calls?**
English and Spanish were fully live when the case study was written, and more languages were in development. Multilingual handling is native, with the language detected directly from the caller's speech.

**Why does tone matter on these calls?**
CEO Victor Hunt said, "Caregivers calling out are often stressed, embarrassed, or dealing with a genuine emergency, and clients' family members are scared." His conclusion was that the AI must meet people where they are emotionally instead of only processing a transaction.

**Did answering more calls affect revenue?**
At one private pay agency it did. A Senior Helpers franchise saw biweekly revenue rise from $96K to $130K, a 35% increase, within six months of deployment. The case study attributes the gain to immediate responses to every client inquiry, after hours included, which won business previously lost to voicemail or a competitor.

**Did agencies need more staff to grow?**
One agency kept the same team size while its managed care hours went from 4,000 to 8,000 per week.

**How much of the work is automated?**
The reported rate is 97%+, which applies to targeted workflows once Zingage is fully deployed.